# Team style rules for `extra*` request options (Anthropic PHP SDK)

The Anthropic PHP SDK lets a call to any endpoint carry undocumented parameters, and it lets code read undocumented response properties. On the sending side there are three associative arrays under `RequestOptions::with()`:

```php
use Anthropic\RequestOptions;

$message = $client->messages->create(
    maxTokens: 1024,
    messages: [['role' => 'user', 'content' => 'Hello, Claude']],
    model: 'claude-opus-5-6',
    requestOptions: RequestOptions::with(
        extraQueryParams: ['my_query_parameter' => 'value'],
        extraBodyParams: ['my_body_parameter' => 'value'],
        extraHeaders: ['my-header' => 'value'],
    ),
);
```

**Rule 1. Use the API's spelling for keys.** Inside these arrays the key is `max_tokens`, although the named argument above is `maxTokens`.

**Rule 2. Supply complete values in `extraBodyParams`.** When a key matches a documented parameter, the extra value takes the place of the whole parameter, nested values included.

**Rule 3. Check header names against the SDK's defaults.** An `extraHeaders` entry replaces a matching header, even one the SDK would have set by default.

**Rule 4. Remember that some headers are exceptions to rule 3.** `Authorization` is an example: when the client gets its token from a CLI sign-in or Workload Identity Federation, the SDK sets that header itself.

**Rule 5. Keep betas out of `extraHeaders`.** Call a beta method and pass its `betas` parameter instead of writing an `anthropic-beta` header.

**Rule 6. Give each query parameter one home.** It is either a documented parameter or an entry in `extraQueryParams`, and never both.